Sentences from two neighborhoods' write-ups got spliced together in a city-guide builder, and the page's loading spinner never went away after the helpers stopped. The developer had funneled every helper's live text into one shared buffer and looped until the connection closed.

Claude Managed Agents (beta) sets two rules for consuming live previews from thread streams in a multiagent session. Each subagent has its own thread, and its previews come from opening that thread's stream with the `event_deltas[]` opt-in:

```
GET /v1/sessions/{sid}/threads/{tid}/stream?event_deltas%5B%5D=agent.message
```

First, run one accumulator per connection. An accumulator is the buffer that joins incoming text deltas, so three open thread streams need three of them. Second, exit the read loop on `session.thread_status_idle`. That event also carries `stop_reason`, worth checking on exit because the thread may be awaiting input or may be paused at the shared budget with `budget_reached`.